QA analyst Ruth wants Claude Code to keep an eye on a test pipeline until it passes, then quit. She worries that it will go on polling long after the work is finished unless she comes back to shut it off.

A self-paced loop suits her. She runs `/loop` with a prompt and no interval, so Claude chooses the wait between iterations:

```text
/loop check whether CI passed and address any review comments
```

In this mode Claude can end the loop on its own once the task is complete. It does so by calling the `ScheduleWakeup` tool with `stop: true`, which cancels the pending wakeup immediately. On Amazon Bedrock, Claude Platform on AWS, Google Cloud's Agent Platform and Microsoft Foundry, or with feature-flag fetching off, dynamically chosen intervals need Claude Code v2.1.248 or later.